Legacy function calling code does not have to be rewritten before it is used to test Claude. Whichever style a project follows, Anthropic's OpenAI SDK compatibility layer honors each function's `name`, `description` and `parameters` while disregarding `strict`, and it fully supports `assistant` turns that record a call in either `function_call` or `tool_calls`. The two declaration styles are `functions[n]` and `tools[n].function`. OpenAI has deprecated the first and advises using `tools`.